To rebuild the full text from a Claude API stream in which the pieces arrive as `" Hello"`, `" my"`, `" name"`, a client joins them in order, since no piece repeats an earlier one. Under the older format, the same stream looked like `" Hello"`, `" Hello my"`, `" Hello my name"`, each update holding all the text so far. The switch to incremental completions in server-sent events (SSE) came with API version `2023-06-01`.